**Q: My MCP client targets protocol version 2026-07-28, but some older servers answer without any `resultType`. I've been rejecting those responses as malformed. Is that correct?**

It isn't. When a server implementing an earlier Model Context Protocol version leaves out `resultType`, your client MUST treat the absent field as `"complete"`. That rule exists for backward compatibility, since earlier versions do not include the field.

The obligation to send it falls on servers that implement 2026-07-28: they MUST include `resultType`. It is a string that indicates the type of the result, so the client can determine how to parse the result object. It appears on results such as `ReadResourceResult` (returned for `resources/read`) and `ListResourceTemplatesResult` (returned for `resources/templates/list`).